**Cloud vendor profile** is the **Credential kind** that makes Claude Desktop on 3P (Claude Desktop set up for third-party inference, version 19.9903.0 or later) authenticate to Claude Platform on AWS with a named AWS profile. Prepare that profile on each device first. Then open **Developer > Configure Third-Party Inference…** and, under **Connection**, pick **Claude Platform on AWS** as **Inference provider** and **Cloud vendor profile** as the credential kind. The profile's role needs the permissions in the policy that AWS sign-in uses, with your own workspace ARN in place of the sample:

```json
{
  "Version": "2012-10-17",
  "Statement": [
    {
      "Effect": "Allow",
      "Action": [
        "aws-external-anthropic:CreateInference",
        "aws-external-anthropic:CountTokens"
      ],
      "Resource": "arn:aws:aws-external-anthropic:us-west-2:123456789012:workspace/wrkspc_01AbCdEf23GhIj"
    },
    {
      "Effect": "Allow",
      "Action": "sts:TagGetWebIdentityToken",
      "Resource": "*"
    },
    {
      "Effect": "Allow",
      "Action": "sts:GetWebIdentityToken",
      "Resource": "*",
      "Condition": {
        "ForAnyValue:StringEquals": {
          "sts:IdentityTokenAudience": [
            "https://api.anthropic.com",
            "https://platform.claude.com"
          ]
        },
        "StringEquals": {
          "aws:CalledViaLast": "aws-external-anthropic.amazonaws.com"
        }
      }
    }
  ]
}
```